**The policy-monitor description mentions a weekly sweep. So I have to arrange the weekly run myself, since the ai-governance-legal plugin won't schedule it?**

Yes, that part is yours to arrange. The policy-monitor skill in Anthropic's claude-for-legal repository says to set up a recurring reminder in your own scheduler to run this command weekly:

```
/ai-governance-legal:policy-monitor
```

Scheduled execution requires a scheduled-tasks integration, and that integration is not bundled with the ai-governance-legal plugin. Run with no argument as shown, or triggered by a schedule, the command works in sweep mode, in which it scans the outputs folder and compares the outputs since the last sweep with the current AI policy.